**Q: I listed a folder in `uploadRoots` before creating it, and planned to let the agent's other tools drop files there. Will `BetaNodeFilePolicy` handle that?**

No on both counts. With `BetaNodeFilePolicy`, the file policy that the Anthropic TypeScript SDK ships for the browser toolset (`browser_toolset_20260801`), you must create the upload roots first, because a missing root grants nothing.

Letting the model's tools write there is unsafe. The check runs once, before the driver opens the file, so nothing the model can reach should be able to write to the roots. Symlinks have a rule too: a symlink inside a root must be relative and must stay inside that root.